# Design note: distributing Claude Code plugins from a remote marketplace

**Scope.** An organization that distributes plugins through a marketplace has four changes from Claude Code 2.1.325 (November 13, 2026) to account for.

**Marking plugins as the organization's.** The release changed which plugins of a remote marketplace count as the organization's. Managed settings must declare them, enable them and list them in `prependPlugins` or `appendPlugins`. The design should not lean on `pluginDigests`, which the same release deprecated and Claude Code ignores.

**Pinning a version.** The marketplace `ref` was changed to accept the full ID of any commit on a branch or tag. The option carries a compatibility cost: clients older than 2.1.325 can't clone such a pin, and a marketplace pinned this way stops loading on them. A commit pin therefore fits only once every machine that uses the marketplace runs 2.1.325 or later, which `claude --version` shows.

**Network path.** On machines where `ALL_PROXY` is the only proxy set, the release switched marketplace and plugin downloads to a CONNECT tunnel. A proxy that refuses CONNECT makes those downloads fail, so proxy support for CONNECT is a prerequisite on such machines.

**Checking plugin contents.** Plugin loading was changed to skip some unsafe paths and links in a plugin's folder, and `claude plugin validate` was changed to report them. Running the command before publishing shows an author which of those paths and links it found:

```bash
claude plugin validate
```